The Admin API can register, check, and attach an Amazon S3 bucket for customer-owned storage in Enterprise Frontier Safeguards (beta), but it doesn't provide the setup file that creates your AWS resources. That file and its commands come from the Claude Console. An Organization Admin opens the [Data retention](https://platform.claude.com/data-controls/retention) page, selects **Organization** at the top, clicks **Finish setup** beside the registered bucket, and stops at **Create in AWS**. Running the file is one option; you can also create the same resources another way, as long as they match it.